Wordsmith is a legal technology company that builds AI-powered tools specifically for in-house legal teams, meaning the lawyers employed inside an organization. Its product helps those teams serve their organizations through contract review, agreement drafting and system integration. Anthropic published a customer case study about Wordsmith, which lists the industry as legal, the company size as small, the location as Europe and the product used as Claude Code.